**Does per-user attribution move Claude Tag charges to people's seats?**

*If Claude Tag now attributes channel spend to individual Slack users, that means it comes out of their seats, doesn't it? I don't want my team hit with that.*

It doesn't. Per-user attribution in Claude Tag leaves billing unchanged. Work Claude does in Slack channels still bills to your organization's usage balance, not to any user's seat. The per-user rows, which Claude Enterprise organizations get by grouping the Analytics API's beta cost endpoint by `claude_tag_user_id`, show whom Claude did the work for so that you can run showback or chargeback reports. Seat billing applies in a separate case: one-to-one DMs from members who have connected a Claude account bill to the sender's own seat.